**The `implicit` field**

`implicit` is a boolean-or-null field on `BetaServiceAccountWorkspaceMember`, the beta Claude API object that represents a service account's membership in a workspace and that Add Workspace To Service Account returns. It is `true` when the membership is the implicit default-workspace membership, which every service account has when no explicit membership exists. An implicit membership carries the role `workspace_user`, and it cannot be removed.